A computational biologist has honestly rated how much his proposed study would matter, and both of his ratings came out low. The work is doable, so he is tempted to continue anyway.

The complete workflow of the scientific-problem-selection skill in Anthropic's Bio-Research plugin stops him here. In Phase 4 (Impact Assessment, Skill 3), the user selects an optimization function suited to the project type and scores the project on both of its axes, with justification. The checkpoint then asks, "Do you score MEDIUM-HIGH on at least one axis?" One axis is enough to pass, and both are not required.

If neither axis reaches that level, the user returns to Skill 1, the ideation skill, to find a higher-impact angle. With two low scores, that return is his next step, ahead of Phase 5 on parameter strategy.